**Avoiding generic answers from an AI**

Generic answers are the usual result when an AI knows nothing about a scientist's work, according to Claude Academy's training for life scientists. The remedy is to supply context, meaning your research, your methods and your goals, and to set things up so that it carries over from one session to the next. AI Fluency for Scientists (beta) covers this under the title "Give AI the context and goals it needs."